Team organizations start with cloud sessions of Claude Cowork allowed, meaning tasks can run on Anthropic's infrastructure instead of on members' machines. An owner who wants to stop this can do so whenever they choose in Organization settings > Cowork by switching off "Run Cowork in the cloud." Enterprise plans have that toggle too. It applies to the whole organization and is distinct from the general Cowork switch.